**Q: Does an inputs review page for a Claude eval need buttons or a form to collect approvals?**

No form is needed, because the user replies in chat and refers to cases by id. The page's job is to make that reply easy. Print the question the user is answering, and print how to answer it. For example: "Do these cases match what the app should handle? Reply in chat with the case id of any you would change."

Below that, show every input, each one in full, with its id and its tags. The visible id is what lets the user point at a specific case in the chat.